`checkEvent(event, data)` is the `ListenersManager` method that dispatches events to listener scripts in the TypeScript email-agent demo of Anthropic's claude-agent-sdk-demos repository. It walks through the loaded listeners, skips those whose `config.event` differs from the event type, and for each match builds a fresh context and awaits the handler, one at a time.

```typescript
for (const [id, listener] of this.listeners) {
  if (listener.config.event !== event) continue;
  try {
    const context = this.createContext(listener.config);
    await listener.handler(data, context);
  } catch (error) {
    console.error(`Listener ${id} failed:`, error);
  }
}
```

Errors are logged, so later listeners run and the email sync survives.